**Q: In the hands-on vulnerability part of Anthropic's "Cyber at the Frontier, Level 1" workshop, does the tool just patch the bug automatically?**

No. The fix in that exercise is a draft, and a person approves it. In the part called "Find and fix," participants take one flaw from scan to draft fix using the Claude Security plugin. They do this by walking through the plugin in a guided browser simulation. Along the way they read the plugin's checked findings and then review the draft fix. The exercise covers a single flaw, followed from the initial scan to the proposed change awaiting human approval.